A graduate researcher, Sun-hee, uses the `gcloud` command line every day for her lab's project. She wants a Claude agent to work through a question from a shell script, but the sample she found expects an Anthropic API key, which she does not have.

Through Google Cloud (Anthropic managed), she uses Google credentials instead. Requests to the beta Create Session endpoint of Claude Managed Agents (POST `/v1/sessions`) are authenticated there with a Google Cloud access token rather than an Anthropic API key. In curl the header is:

```bash
-H "Authorization: Bearer $(gcloud auth application-default print-access-token)"
```

The header name and the `Bearer` prefix match the direct Claude API, and only the value changes. The shell runs the `gcloud` command and inserts the printed token, so the header needs double quotes. Sun-hee sends the request to the `claude.googleapis.com` URL that contains her project ID and workspace ID and ends in `/invoke/v1/sessions`.